Structured outputs, the Claude Platform feature that makes Claude's reply follow a JSON schema, has qualified eligibility for zero data retention (ZDR). Prompts are not stored, and neither are Claude's outputs. The JSON schema alone is cached, and it stays for up to 24 hours since its last use. Restrictions apply to Covered Models.